# Worked example: reading the Brand Guidelines skill

A custom skill is a directory with a `skill.md` file that gives Claude specialized knowledge or a workflow. Skills work on Free, Pro, Max, Ultra, Team and Enterprise plans with code execution enabled. The Claude Help Center illustrates the format with a skill for a company called Acme Corp, abridged here:

```markdown
## Metadata
name: Brand Guidelines
description: Apply Acme Corp brand guidelines to all presentations and documents

## When to Apply

Apply these guidelines whenever creating:
- PowerPoint presentations
- Word documents for external sharing
- Marketing materials
- Reports for clients

## Resources

See the resources folder for logo files and font downloads.
```

**Metadata.** The required `name` and `description` come first and belong in the YAML frontmatter that must open the file. Claude decides whether to invoke a skill by its description, so that line has to be clear and specific about when the skill applies. This one names both the action and the outputs.

**Body.** The full example has six Markdown sections: Overview, Brand Colors, Typography, Logo Usage, When to Apply and Resources. When to Apply lists the covered outputs, and Resources points to a folder of logos and fonts.

**Growing it.** Suppose Acme accumulates long rules that matter only for client reports. Content tied to one scenario can move into another file in the skill directory, such as `REFERENCE.md`. Mentioning that file in `skill.md` helps Claude decide whether to open it while executing the skill.

**More models to copy.** Anthropic keeps example skills that serve as templates at https://github.com/anthropics/skills/tree/main/skills.